gtm-tag-build, included in the Claude marketplace plugin Google Tag Manager Skills by PaidSync.ai, plans a new Google Tag Manager tag end to end. Its plan includes the event the site must push, the trigger, the data layer variables, the tag itself with its settings and consent requirement, and a test in preview mode.